Two agents at a cycling-tour company, both on the Claude API, have different context troubles. The route checker has piled up old elevation lookups that no longer matter. The itinerary builder holds conversations so long that they approach the context window limit.

Context editing suits the route checker. It is for context that grows stale over many turns: it clears old tool results and thinking blocks based on configurable thresholds, and it writes no summary.

Compaction suits the itinerary builder. It is for conversations likely to reach or exceed the context window limit: earlier context is summarized, server-side, into a compaction block, and the harness must handle `response.content` correctly.

The two differ in trigger, staleness versus the limit, and in method, pruning versus summarizing. Both operate within a single session.